A game developer is adding a talking shopkeeper to a prototype. She needs reference code that captures a player's voice live, keeps track of earlier turns, and plays replies smoothly.

The `stream_voice_assistant_websocket.py` script in the ElevenLabs <> Claude cookbook, part of the claude-cookbooks repository, demonstrates four implementations that the cookbook calls production-ready. Real-time microphone recording is done with sounddevice. Continuous conversation with context retention carries the exchange across turns. WebSocket-based streaming is used for minimal latency, and a custom audio queue provides seamless playback. Her three needs map to the recording, the context retention and the audio queue, while the WebSocket streaming targets delay. After setting up the environment, she can hear all four working together by running:

```bash
python stream_voice_assistant_websocket.py
```